For weeks, a chief technology officer at a logistics firm has compared AI coding products, assuming that the right purchase will settle whether his engineers take to it. He asks what actually decides the outcome.

Anthropic's article "How to scale agentic coding across your engineering organization" puts the weight elsewhere. Drawing on work with engineering teams across different industries, it says successful adoption depends less on the specific tool and more on how an organization approaches four things: workflow changes, skill development, team dynamics and success measurement. Agentic coding tools are those that understand broader context and handle multi-step tasks, going beyond basic code completion.

The CTO's plan therefore needs answers on those four points: how daily work will change, how engineers will build skill, how teams will work together, and how success will be measured.